**Briefing for maintainers: what the pr-review-crew approval count relies on**

`pr-review-crew`, a quickstart in Anthropic's claude-quickstarts repository, reviews pull requests with a crew of Claude agents. In enforce mode its check `review-crew / people` compares the approvals a pull request has with the approvals it needs. Each side of that comparison rests on particular data.

**Who is eligible.** A reviewer counts when three conditions hold together: the person has write access, wrote none of the pull request's commits, and has a latest review that approves the current head. Whoever opened the pull request is always excluded. So is everyone who committed to it, and accepting one of the crew's suggested changes is a way of committing. A maintainer who intends to supply an approval should therefore leave the suggestions for someone else to accept.

**How authorship is known.** The check takes a commit's writer from its author and committer, as GitHub links them. The crew's CI README names two weaknesses: one person can pass as another, and GitHub's list stops at 250 commits.

**Where the lower counts originate.** A low-risk change with no finding proved by a test needs no approval, and a medium-risk change or any proven finding needs one. The count for low and medium changes is drawn from the crew's report. The author of that report is the job that ran the pull request's own code inside the sandbox, and the README's instruction is brief: "Keep the sandbox on."